# Briefing: exposing the Chat SDK × Claude Managed Agents quickstart to real users

**Subject.** The browser research analyst in `managed-agents/chat-sdk` (anthropics/claude-quickstarts), built on the web adapter of Vercel's Chat SDK with a Managed Agents session behind each conversation.

**Network exposure.** The server binds to `127.0.0.1` by default, which is loopback-only on purpose. A VM or container running `npm start` works after `HOST` is set to the bind address. Any host qualifies if it lets a response stream stay open for minutes.

**Authentication.** The demo's `getUser` function must give way to a real session lookup that returns `null` for anonymous requests. Nothing else stands between the public internet and the API budget. Once real auth is in place, a `null` return or a thrown error makes `/api/chat` respond with 401, a status the shipped demo never produces.

**Spend.** Authentication alone is not treated as enough. The quickstart advises checking the resolved user ID against an allowlist inside `getUser`, or rate-limiting per thread in the message handler.

**Isolation between users.** Record the resolved user ID in the session's `metadata` at creation, then filter on it in both `listSessions` and `ownedSession`, the ownership check for session IDs. This stops one user from listing or replaying another user's conversations.

**Logging.** Event types, tool names and session IDs go to the server log; message content never does. Any added logging should preserve this, and the log sink should have a retention policy.

**A limit of the surface.** Web v1 cannot deliver proactive sends such as scheduled briefs, because the adapter writes only while answering a request. Messages that the bot initiates need a push-capable adapter: Slack, Telegram or WhatsApp.